`/commercial-legal:review`, a skill in Anthropic's Commercial Counsel plugin, routes agreements to review skills by their titles and has a fallback for when titles are not enough. If the structure remains genuinely ambiguous after the titles have been read, as with a document titled "Agreement" that lists no exhibits, Claude is told to read the first two pages of the body to resolve it, "then stop and route."